Inside a `DemoRequestHandler` class for a dental-equipment supplier's Java sales portal, a developer is about to declare the shape of Claude's answer right next to the method that calls it. Where that class is declared matters. With JSON outputs, the structured outputs feature that makes Claude return JSON matching a schema, the Claude Java SDK derives the schema from a class passed to `outputConfig()`. That class should be a top-level class or a `static` nested class.

Keeping it inside the handler is fine as long as it carries the `static` modifier:

```java
static class ContactInfo {
    public String name;
    public String email;
    public String plan_interest;
    public boolean demo_requested;
}
```

The developer then adds `.outputConfig(ContactInfo.class)` to `MessageCreateParams.builder()`. Declaring `ContactInfo` as a top-level class is the other accepted option.